A deployment script has failed three mornings in a row, and Rashid, the site reliability engineer on call, has pasted the errors into a Slack thread. His team hasn't agreed whether to patch the script or replace it, so he wants to learn why it breaks without anyone touching the code yet.

Claude Tag can deliver a root-cause diagnosis with no pull request. Rashid asks for the diagnosis alone in that thread:

```text
@Claude why is this failing? Trace it to a cause and post what you find — diagnosis only, no fix.
```

The prompt names a cause as the deliverable instead of a patch, and that keeps the session from jumping ahead to code changes nobody asked for. The findings land in the thread, and the decision about what to do stays with the team. The channel needs a code connection such as GitHub.